The context window of Claude Fable 5.2 is 1M tokens. On the current tokenizer, which arrived with Claude Opus 4.7, that amount corresponds to roughly 555k words or 2.5M Unicode characters. Models released before Claude Opus 4.7 count text differently and fit about 750k words into 1M tokens. As a smaller reference point, 200k tokens is roughly 150k words. All of these conversions are approximate.